In a Java 17 app for a ski resort, a home-grown class named `ToolAdapter` rewrites lift-status functions from a Model Context Protocol (MCP) server into Claude tool definitions. A second class does the same for trail maps and canned announcement prompts. The team wants to delete both.

The Anthropic Java SDK's client-side MCP helpers, found in the `anthropic-java-mcp` artifact (Java 17 or later), do these conversions through the `BetaMcp` class:

- `BetaMcp.mcpTools(tools, mcpClient)` produces Claude API tools for `client.beta().messages().toolRunner()`, which executes tool calls automatically.
- `BetaMcp.mcpMessages(messages)` converts MCP prompt messages, such as an announcement template, to Claude API message format.
- `BetaMcp.mcpResourceContents(resource)` converts a resource to content for a message.
- `BetaMcp.mcpResourceFiles(resource)` converts a resource for file upload.

The app still opens and manages its MCP client connection itself, and passes that client in as `mcpClient`.